"We used this provider at my last job, and they never learned from our prompts," a procurement manager says. He wants to skip that part of a new contract and move the purchase along.

His memory may be accurate and still not settle the question. According to the `vendor-ai-review` skill in Anthropic's claude-for-legal repository, vendor AI terms have historically varied widely on whether API inputs can be used to train or improve models. Some vendors permit it by default, others prohibit it, and many have changed their position over time. What a vendor promised under an earlier agreement may therefore differ from what it offers now.

For that reason the skill tells Claude not to assume any particular vendor's current stance without reading the specific agreement. The manager should supply the actual document to `/ai-governance-legal:vendor-ai-review` so the clause is checked as written.